Luca runs a one-person business that answers questions about appliance repair manuals. His app sends the same long manual text to the model over and over, and much of his usage is that repeated material being read back from storage instead of processed fresh. He wants to know what this part costs on the newer model.

The billing item is the cache read, meaning tokens read from the cache. Anthropic's changelog says that with Claude Fable 5.1 and Claude Mythos 5.1, cache reads drop to $0.25 per million tokens. At that rate, 40 million cache-read tokens on Fable 5.1 come to $10.

Luca should apply the figure only to these two models, because the price of a cache read differs by model. The $10 / $50 per million token price is the same as for Claude Fable 5.